**Cache duration for conversations with a person in the loop**

Cache duration is how long prompt caching keeps a cached prefix on the Claude API, and the default is 5 minutes. A 1-hour duration also exists and costs more to write: 2x the input price instead of 1.25x. The default suits agent loops whose turns are seconds apart. When a person waits between turns, the choice should come from data: count the gaps between consecutive requests in a conversation and select the duration from that count.